Picture a team that runs a self-hosted worker for Claude Managed Agents and wants to check the work queue from that same machine. The queue's `stats` and `stop` calls are control-plane calls (beta header `managed-agents-2026-04-01`) that need the API key, so the shortcut would be to export the key next to the worker. That shortcut puts a credential scoped to the whole organization within reach of the tools the agent runs. The team should issue these calls from another machine and leave `ANTHROPIC_API_KEY` unset on the worker host.